Claude Code is an agentic coding tool from Anthropic: beyond answering questions, it understands a codebase, executes commands and handles entire development workflows from natural-language instructions. It works in the terminal, in an IDE, in the browser and even in Slack. Its strongest uses are software development, codebase navigation and git workflows. Developers who like to stay in their terminal next to their existing IDE and development tools can use Claude Code without switching to a separate interface.